**Bringing months of context to a Team workspace**

Priya's architecture firm has just given her a seat on its Claude Team plan. Another AI assistant already knows her projects and drafting preferences, and she doesn't want to explain everything again.

Claude has a built-in memory import flow that brings memory over from other AI providers, on the web and in Claude Desktop. The exact steps depend on which memory experience she has. Priya sees **Memory** in **Settings > Capabilities**, so she is on the legacy memory experience, which a small number of Team and Enterprise organizations still use. In the updated Settings layout, the sign of the legacy experience is a **Generate memory from chat history** setting. Legacy users can use the import flow too. Memory imports are experimental, and Claude may not always incorporate imported memories successfully.